**Enabling SSH sessions in Code on Claude Desktop on 3P**

SSH sessions in the Code surface of Claude Desktop on 3P (third-party) stay off until hosts are listed, either by the app's administrator or in the device's Claude Code managed settings. An entry of `*` permits every host. An allowed host may receive the session's inference credential (not an AWS sign-in or a Google credentials file), and `otlpEndpoint` adds the collector endpoint and its headers to what is forwarded. The array of strings that holds the hosts, available from version 1.40609.0, is `sshHostAllowlist`.